**Q: I'm new to this. When skill-creator writes prompts that are supposed to activate my skill, what kinds of prompts is it trying to include?**

Coverage is the goal. In the skill-creator skill from Anthropic's claude-plugins-official repository, these are called should-trigger queries: test prompts on which Claude is expected to invoke the skill. The skill asks for different phrasings of the same intent, some formal and some casual. It wants cases where the user never names the skill or the file type but clearly needs the skill anyway. It also adds some uncommon use cases, along with cases where the skill competes with another skill but should be the one that wins.